**The `slack_channel` member and its `slack_channel_id`**

`slack_channel` is a member of `items.sources.guest_policy` and of each entry in `items.sources.instructions` in the `anthropic_beta_claude_tag_slack_channels` data source of the Anthropic Terraform provider. Those two attributes report the settings levels behind a Slack channel's guest policy and its instructions. The member has a read-only string, `slack_channel_id`, which is the channel's identifier and starts with `slch_`. It differs from the data source's optional top-level `slack_channel_id` argument, which takes Slack's own identifier for a channel.

```
items.sources.guest_policy.slack_channel.slack_channel_id
items.sources.instructions.slack_channel.slack_channel_id
```